**Alternative transports in MCP authorization**

Alternative transports, in the Model Context Protocol (MCP) authorization specification version 2026-07-28, are those that are neither HTTP-based nor STDIO. Authorization is optional for MCP implementations, but when one supports it over an alternative transport, it MUST follow established security best practices for its protocol. This rule is a MUST, whereas the HTTP-based and STDIO rules are stated as SHOULD and SHOULD NOT.